**I've got a setup token for the correct MCP tunnel in Claude Enterprise. On Helm, where do I put it, and what if there's an old one in the cluster?**

It belongs in a Kubernetes Secret named `tunnel-setup`, under the key `setup-token`. These commands delete any existing Secret of that name and create the new one from the token you paste at the prompt:

```bash
kubectl -n mcp-tunnel delete secret tunnel-setup --ignore-not-found
(
  printf 'Setup token: '; read -rs TOKEN; echo
  [ -n "$TOKEN" ] && printf %s "$TOKEN" |
    kubectl -n mcp-tunnel create secret generic tunnel-setup \
      --from-file=setup-token=/dev/stdin
)
```

Success looks like `secret/tunnel-setup created`. When correcting a domain or ID, this step is for installs whose certificate authority (CA) was created by setup. Replace `mcp-tunnel` if your install has another name.